**Briefing: the authorization-scheme limit in the Managed Agents vault**

**Subject.** The Sentry triage quickstart (`managed-agents/sentry` in anthropics/claude-quickstarts) documents a known limitation in how the Claude Managed Agents vault, Anthropic's credential store for hosted agents, authenticates to MCP servers.

**The limit.** According to the quickstart's README, every MCP credential leaves the vault as `Authorization: Bearer <token>`. That holds for the `mcp_oauth` type and the `static_bearer` type, and neither offers a field for choosing another scheme.

**Why it matters for Sentry.** Organizations with enforced SSO normally run unattended automation on an organization-issued token, either an org auth token or an internal integration token, which has no tie to a user's session. The hosted server `mcp.sentry.dev` takes such a token only in the form `Authorization: Sentry-Bearer <token>`. The scheme name belongs to the server, is the same for all organizations, and is not an organization setting.

**Evidence.** A test with the quickstart's user-bound OAuth token against Sentry's own organization gave HTTP 403 on all calls, even though consent had succeeded. The exact response depends on an organization's configuration, so the README says to regard any SSO-enforced or policy-restricted org as potentially affected until a manual run proves otherwise.

**Status.** The quickstart cannot serve organizations that reject user-bound OAuth tokens until the platform adds an authorization-scheme option to `static_bearer`.

**Scope.** The gap extends to any MCP server that expects a non-`Bearer` scheme for pre-issued tokens. It does not reach interactive use of the Claude Code Sentry plugin, whose OAuth session is held by Claude Code itself.